**Q: Am I right that the road trip planner quickstart uses the same code to render old history and live messages?**

Yes. The road trip planner, a Claude Managed Agents quickstart in anthropics/claude-quickstarts, has one fold in `src/lib/transcript.ts` that converts an array of session events into renderable turns. It runs that fold over hydrated history, meaning the event log fetched when the page connects, and also over the live event array that fills while a turn streams. Both paths share the function, so reloading the page renders what streaming rendered, and that includes the turn stats.